If a bug fix from Claude Fable 5 arrives with cleanup or refactoring nobody requested, that is a behavior to guard against at higher levels of effort (the intelligence, latency, and cost control). Tell the model not to add features or abstractions past the task's needs and to pick the simplest approach that works well. Lines like these extend the restriction:

```text
Don't add error handling, fallbacks, or validation for scenarios that cannot happen. Trust internal code and framework guarantees. Only validate at system boundaries (user input, external APIs). Don't use feature flags or backwards-compatibility shims when you can just change the code.
```

Together they form a scope-limiting prompt.